A tutoring business owner pays two instructors through an online payment service. One instructor mentions that the service sends its own tax form, and the owner wonders whether she still has to send one. The 2024 year-end 1099 example in the tax-season-organizer skill of Anthropic's Small Business plugin raises this overlap and hands the decision to the accountant.

Its prep list includes a payment processor note. According to that note, PayPal issues its own 1099-K to contractors receiving USD 600 or more in goods & services payments. The note names two sample payees, Jenna Torres and Northwind Design, who received payments via PayPal. It says the accountant should confirm whether the business still needs to issue a 1099-NEC for these two, or whether PayPal's 1099-K covers the reporting obligation. Both stay in the candidates table meanwhile.